Henrike, a freelance hardware consultant, has a half-finished circuit board that needs one revision and then an export for her client. She also ran into what looks like a bug and wants to report it. She wonders whether Claude can handle both jobs.

The EasyGerber plugin in the Claude marketplace includes a component named easygerber whose description covers both. According to its listing, it lets Claude "Create, inspect, revise, export, or explicitly delete EasyGerber circuit boards, or submit user-requested EasyGerber feedback, using its remote MCP tools." Those are EasyGerber's remotely hosted MCP tools. The uses named in the listing include EasyGerber board work and bug reports.

Two qualifiers in the description matter for Henrike: deletion is described as explicit, and feedback as user-requested. Her revision and export fall under board work, and her bug report is something she asks Claude to submit.